**Q: In Claude's Finance plugin, what's the command for explaining why we missed budget, and is it the same one for tying the GL to the bank?**

Those are two different skills in the Finance plugin. For the budget miss, type `/variance-analysis`. It breaks financial variances down into their drivers, with narrative explanations and waterfall analysis. For tying out, type `/reconciliation`, which reconciles accounts by comparing GL (general ledger) balances against subledgers, bank statements, or third-party data. A skill is a written procedure Claude follows for one task, and once the plugin is added, both can be run in any chat by typing `/` and the name.